# The review-pr Command in Claude Cookbooks

The anthropics/claude-cookbooks GitHub repository, a collection of code and guides for developers building with Claude, contains a slash command file at `.claude/commands/review-pr.md`. The file is a Markdown document of instructions for Claude, preceded by a frontmatter block of settings. Its description reads "Review an open pull request and optionally post the review to GitHub". The command accepts one input, `$ARGUMENTS`, which holds the number or the URL of the pull request (PR) to be reviewed.

The frontmatter names the tools available to the command under `allowed-tools`:

```
---
allowed-tools: Bash(gh pr checkout:*), Bash(gh pr diff:*), Bash(gh pr view:*), Bash(gh pr review:*), Bash(git diff:*), Bash(git log:*), Task, Read, Glob, Grep, AskUserQuestion
description: Review an open pull request and optionally post the review to GitHub
---
```

Six of the eleven entries are shell patterns: four `gh pr` subcommands (`checkout`, `diff`, `view` and `review`) and two `git` subcommands (`diff` and `log`). The remaining five entries are `Task`, `Read`, `Glob`, `Grep` and `AskUserQuestion`.

Below the frontmatter, the work is divided into six numbered steps. Claude checks out the PR, gathers context about it, and has the code changes reviewed. It then presents the review to the user, asks about posting it, and posts it if the user approves. The word "optionally" in the description corresponds to the last two steps, because publication on GitHub depends on the user's answer in the fifth step.